**Keeping a paginated usage fetch from looping forever**

A loop that follows pages of Claude API usage data benefits from a hard stop in addition to the `has_more` and `next_page` checks, which signal whether another page exists. The Claude Cookbook's per-model example counts each request to Anthropic's Admin Messages Usage API (`usage_report/messages`) and quits after ten, while adding each page's tokens into one running set of totals. Pages beyond the tenth are left out of those totals. The Python code expresses the limit as `max_pages = 10` and tests it with `while page_count < max_pages:`.